Nothing in the wording changed, yet a job board's usage dashboard shows its listing-rewrite prompts growing noticeably on the day traffic moved from Claude Haiku 4.5 to Claude Fable 5. The developer searches for duplicated text and finds none.

The tokenizer, which turns text into tokens, explains the jump. Claude Fable 5, 5.1 and 5.2 and Claude Mythos 5, 5.1 and 5.2 use the tokenizer introduced with Claude Opus 4.7. A prompt counts roughly 30 percent higher on them than on models before Claude Opus 4.7. That percentage is approximate, since the exact increase depends on the content.

For the job board's own number, the developer uses the Claude API's token counting endpoint. A typical listing prompt is counted once with `claude-haiku-4-5-20251001` and once with `claude-fable-5`, and the two `input_tokens` values are compared.